"Cut latency" is the goal under which `/claude-api hillclimb` tries prompt wordings for a Claude API application, checking each against the project's eval, its test of answer quality. That makes a runnable eval a prerequisite. Where there is none, `/claude-api latency-optimize` addresses the gap before anything else: it states once that the eval is missing and offers `/claude-api build-eval` once. If the developer agrees, the eval can be built in the same session.